**Tunnels** is the page in claude.ai **Organization settings** that an Owner (a member with the Owner or Primary Owner role) sees once the organization has access to MCP tunnels. These tunnels connect private Model Context Protocol (MCP) servers as custom connectors. A Claude Enterprise subscription doesn't grant that access: Anthropic turns tunnels on per organization, after you ask your Anthropic account team. Organizations in the claude.ai research preview already have the page, yet they must still request access before they upgrade.